`allow_package_managers` is a setting inside the `networking` object of a Claude Managed Agents (beta) environment, the resource that defines an agent's sandbox. When the networking type is `limited` and this setting is true, code running in the sandbox can reach public package registries and code hosts. A Python SDK config for a cloud environment writes it this way:

```python
config={
    "type": "cloud",
    "networking": {"type": "limited", "allow_package_managers": True},
}
```